**How `add_expense` updates UI state**

`add_expense` is the example TypeScript action in the UI state and components design of the claude-agent-sdk-demos email agent. It reads the financial dashboard state through its `ActionContext`, substitutes an empty initial object when the result is `null`, modifies the object, and saves all of it.

```typescript
const stateId = 'financial_dashboard';

let state = await context.uiState.get<FinancialDashboardState>(stateId);
if (!state) {
  state = {
    expenses: [],
    income: [],
    categories: {},
    monthlyTotals: {}
  };
}

state.expenses.push(expense); // expense is built from params

await context.uiState.set(stateId, state);
```